**When events stop before the turn is over**

Imagine a deploy running in a background thread when events stop arriving, before any event has reported that the agent's turn is over. This failure is a stream that ends early. The Python client from the async tools tutorial for Claude Managed Agents (beta) reads one session event stream and includes no code for this situation. Handling it is your job when you move the client into your own application, and it is one of the failures to cover there, not the only one.